**Replacing, clearing or leaving a Claude Tag Bundle's plugins**

To replace a Bundle's plugins, send a list of IDs; duplicates in it are ignored. To remove them all, send an empty list or `null`:

```json
{"plugin_ids": []}
```

Omitting the field leaves the plugins as they are, and adding an extra field gets a `400` response. All of these outcomes turn on `plugin_ids`, the only field accepted by Update Bundle Plugins in the beta Claude Tag API (Claude Enterprise organizations only).